**I like to know what a plugin exposes before adding it. Which tools come with Glovo in Claude?**

Glovo's listing in the Claude marketplace names two tools, meaning the functions the plugin makes available to Claude:

- `search_products`
- `render_products_carousel`

The listing gives only these names, with no parameters or individual descriptions. It does describe the overall experience: you ask for what you need in your city in your own words, refine the results by budget, brand, features, ratings or preferred stores, and view live availability, prices and store details. Neither tool name refers to checkout, and the listing says that Claude sends you to the Glovo app or website to complete a purchase.